Refusals keep reaching the readers of a true-crime book club's discussion bot, even though its maintainer configured backup models last week. The backup models are never tried.

The maintainer is using client-side fallback, a beta Claude SDK middleware that resends a refused request to fallback models from a list. Two conditions leave it inactive, and both are quick to check.

The first is the method being called. The middleware acts only on the beta Messages method, so the bot's calls need to go through the beta namespace:

```
client.beta.messages.create
```

Any call outside that namespace passes through untouched and is never retried, however the client is configured.

The second is the list itself. An empty fallback list turns the middleware off, even for beta calls. If the bot already uses the beta method, the maintainer should confirm that the list holds at least one model.